# Four mistaken assumptions about memory stores in self-hosted sandboxes

Memory stores are attached to Claude Managed Agents sessions as resources. When the environment is `self_hosted`, so that tools run on your own infrastructure, these beliefs lead to trouble.

**"Self-hosted sessions need a different request."** They do not. Session creation takes the same entries as for a cloud session, and the same ceiling of 8 stores per session applies:

```python
resources=[{"type": "memory_store", "memory_store_id": ..., "access": ...}]
```

**"Anthropic mounts the store into my container."** That describes cloud sessions, which receive a live FUSE filesystem from Anthropic. In a self-hosted sandbox the SDK worker does the job: `EnvironmentWorker`, or its `handle_item()` (Python), `handleItem()` (TypeScript) or `HandleItem()` (Go), downloads a working copy and syncs it.

**"Any worker will do."** Mounting exists only in the Python, TypeScript and Go SDKs. The `ant` CLI worker leaves stores unmounted, and so do the C#, Java, PHP, Ruby and Rust SDKs. This decides the entrypoint of a per-session container. `ant beta:worker run` suits sessions that have no stores, while a session with stores requires `EnvironmentWorker(...).handle_item()`.

**"It works wherever Claude is offered."** Two platforms are excluded. Memory stores for self-hosted sandboxes are not available on Claude Platform on AWS, nor on Claude Models on Google Cloud (Anthropic managed). Changing the SDK or the entrypoint does not lift that restriction.